Modest utility multiplied by massive reach can make an invention transformative. The Foldscope illustrates this for education, and a fitting description of it is "Democratizes microscopy for global education." That judgment and that phrasing are given in the Optimization Function Selection skill, which guides scientists in deciding how their project's impact should be evaluated and is included in the bio-research plugin published in Anthropic's knowledge-work-plugins GitHub repository.